Grace built a small dashboard with Claude that pulls order counts from her shop's inventory system. After an update, it asked for her permission every time it fetched data. Her employer runs Claude Desktop as a third-party (3P) deployment.

The dashboard is a live artifact, and each fetch is a call to an MCP (Model Context Protocol) tool. Claude Desktop v7.37095.0 (2026-11-24) changed live artifacts in third-party deployments to ask for approval at each MCP tool call when `mcpPersistentAlwaysAllowEnabled` is `false`.

One exception exists, and it has two parts. The organization must provide the server, through `managedMcpServers` or an organization plugin, and must also set the tool to `allow`. Grace's administrator can end the repeated prompts by providing the inventory server in one of those ways and setting that tool to `allow`.